AskUserQuestion, which Claude uses to put questions to the user during plugin customization, always includes a Skip button and a free-text input box for custom answers, according to the search-strategies reference of the cowork-plugin-customizer skill in Anthropic's knowledge-work-plugins repository. For that reason the reference tells Claude not to include `None` or `Other` among the options it offers.